**Q: Claude seems to know what day it is, so I assumed it also knows the time. Can my Claude API app rely on that for scheduling?**

No, knowing the date doesn't mean knowing the time. Claude Academy's "Building with the Claude API" course describes Claude's time awareness as limited: it might know the current date, but not the exact time. The course states this about Claude in general, without tying it to a model version.

If your application needs precise time, give Claude a custom tool, a capability you build yourself, that returns the current date and time. The course's reminder project does this with a tool it calls "get the current date time," which supplies the precise starting point Claude needs when handling a reminder request.